**`admin_setup_checklist_step_delegated` and its cancellation**

`admin_setup_checklist_step_delegated` is a Claude Compliance API activity type that records a step of the Claude Enterprise admin setup checklist being delegated to a teammate. The teammate can be an organization member or an email address that has not joined the organization yet, and the delegation replaces any earlier delegation of that step. `admin_setup_checklist_step_delegation_cancelled` records that a step's delegation was cancelled. Both types are returned by `GET /v1/compliance/activities`.